"Avoid mentioning competitors" and "increase output consistency" are two guardrails for a Claude customer support chatbot. The first is implemented with a competitor mention filter, which maintains brand focus by leaving any competitor's products or services out of responses. The second prevents Claude from changing style or going out of character, and it is meant to hold even during long, complex interactions.